Months ago, Priya stopped Claude Code from sending usage data by adding a line to her `~/.zshrc`. She has since changed her mind and edited the value from `1` to `0`, yet she is still opted out.

The line sets `DISABLE_TELEMETRY`, and Claude Code treats any non-empty value of this environment variable as an opt-out of telemetry. Unlike most on/off variables, `0` and `false` opt out just as `1` does. While the variable is set, Claude Code also stops fetching feature flags.

To turn telemetry back on, Priya deletes the line from her profile and unsets the variable before launching:

```bash
unset DISABLE_TELEMETRY
claude
```

Had she set it under the `env` key of a `settings.json` file, removing the entry would take effect the next time she launches `claude`, not in the running session.